The on-call developer at a podcast hosting service is ready to shut down the private link between Claude and the episode analytics server, because a certificate's private key may have leaked. On the settings page for that link, an MCP tunnel in Claude Enterprise, she looks for a **Connect tokens** section and finds none.

That missing section changes the order of work. A compromised tunnel gets the response for a research preview tunnel first when its page shows any of these signs:

- A **Beta** badge
- A **Beta token**
- No **Connect tokens** section

One exception applies. If the research preview steps are what sent the team to the compromise response, the team skips them and carries on. A page with none of the three signs goes straight to the standard start, where an Owner archives the tunnel and the engineer saves the logs.